`sdk_host.decision` on Claude Code's `claude_code.host.mobile_simulator.action` OpenTelemetry event (v2.1.213 or later) is a constant: its value is `"accept"` every time. That holds even when Claude Desktop's iOS Simulator tool refuses the call itself, as it does for a device the user didn't allow. The attribute therefore can't be used to find blocked calls. For calls that Claude Code rejects by permission policy, query the tool decision events with `decision: "reject"`.